**Q: Can we flip all production traffic from Claude Sonnet 5.5 to Claude Sonnet 5.6 in a single deploy? Volume is high.**

Move it gradually. On the Claude API, Claude Sonnet 5.6 shares its rate limits with Claude Sonnet 5.5, including any custom limits you have. The new model doesn't come with a separate set of rate limits.

The ramp limit is the exception: Claude Sonnet 5.6 has its own. Traffic that fits within the shared rate limits is still subject to that separate ramp limit. For heavy traffic, shift requests to `claude-sonnet-5-6` in stages instead of all at once.